**From saved definition to tonight's banquet plan**

A catering company's developer has defined a menu-planning agent with `client.beta.agents.create()` in Python and now holds an `agent` object, but no planning has happened. A 200-guest banquet needs its own run with its own conversation.

In Claude Managed Agents (beta), that run is a session, a stateful resource that stores history on the server and exchanges events with the client. Creating one takes two arguments:

```python
session = client.beta.sessions.create(
    agent={"type": "agent", "id": agent.id, "version": agent.version},
    environment_id=environment.id,
)
```

`agent` is a reference with three keys: the type `"agent"`, the agent's ID and its version. `environment_id` is the ID of an environment, shown here as `environment.id`. The banquet brief is sent afterward as a `user.message` event addressed to `session.id`. The session's transcript persists until it is deleted.